**MCP tunnels: reaching a private server from Claude**

The Model Context Protocol (MCP) is the protocol that an MCP server speaks when Claude uses it. Some MCP servers live on the public internet, and others run only inside a company's private network. An MCP tunnel addresses the second case: it gives Claude a path to an MCP server that sits inside your private network.

Consider an internal knowledge base that has an MCP server in front of it. You want Claude to search that knowledge base, but the server is private. A tunnel supplies the route that is missing between Claude and the server.

The defining property of an MCP tunnel is where its connections begin. They start inside your network. Because of this, your firewall needs no inbound rules for the tunnel to work.

Two situations call for a tunnel. In the first, Claude has to use an MCP server that can't have a public endpoint. In the second, you can't allow inbound traffic from Anthropic's IP addresses. The second situation ties directly to how the tunnel connects, since connections that begin on your side remove the need to admit traffic through an inbound rule.

MCP tunnels can be used with Claude Platform, where they are in research preview, and with Claude Enterprise, where they are available.